**Claude can't clone one of our GitHub repos from Slack. Should I add a GitHub allow entry to the Claude Tag Bundle?**

That won't help in an environment that Anthropic hosts. Git operations on GitHub, and GitHub API requests too, are outside what a Bundle's domain entries cover: an allow entry doesn't permit them and a block entry doesn't stop them.

What controls those requests is the set of repositories that Claude can use, so check whether that repository is among them. The same goes for the opposite goal. To limit Claude's Git or API access on GitHub, work with the repositories it can use. Domain entries are managed with the Claude Tag API, which is in beta and limited to Claude Enterprise organizations.